The overall active users figure is the number to use when counting people in Claude analytics for an organization whose members have the unified Claude experience, the Enterprise plan feature that brings Chat and Cowork together. Administrators should rely on it rather than adding the products together. A related limit applies to the claude.ai admin dashboard: its Top connectors and Top skills cards do not include "Chat and Cowork unified" usage.